Priya builds lecture tools for a university. Professors teach over Zoom and show slides, and she wants her Windows application to get the actual pixels of those slides as they appear, so that her own code can work on them.

The Zoom Meeting SDK for Windows can deliver them. According to the screen share raw data capture example in the partner-built Zoom plugin for Claude, kept in Anthropic's knowledge-work-plugins GitHub repository, the SDK lets an app receive raw screen share data from participants who are sharing their screen. The data arrives as YUV420 frames, which hold one luminance plane (Y) and two chrominance planes (U and V).

Priya's app implements an `IZoomSDKRendererDelegate`, starts raw recording, creates a renderer and subscribes to the sharing professor's user ID with `RAW_DATA_TYPE_SHARE`. Each frame then reaches `onRawDataFrameReceived`, where her code can display, encode or analyze it.